**Q: I always thought the Claude Team plan was strictly a flat fee per seat. Can anything else land on the bill because people use Claude a lot?**

Yes, under one condition. If usage credits are enabled on your Claude Team plan, the bill may include charges for usage that goes beyond seat limits. Usage credits are the mechanism that covers use past what a seat includes, so with them turned on your total can be more than the seat charges alone. Don't confuse usage credits with the monthly Claude API credits that Team plans include, since that API usage is never charged to your Claude plan. If your Team bill is higher than the seat math suggests, check whether usage credits are enabled.